**Reading the gauge: what the tools-per-message average says about a Claude agent**

This Python snippet condenses a run of the Claude Messages API into one figure. Fill `messages` with the Message objects that `client.messages.create` returned.

```python
messages = []  # Message objects from the run

tool_call_messages = [
    msg for msg in messages if any(block.type == "tool_use" for block in msg.content)
]
total_tool_calls = sum(
    len([block for block in msg.content if block.type == "tool_use"])
    for msg in tool_call_messages
)
avg_tools_per_message = (
    total_tool_calls / len(tool_call_messages) if tool_call_messages else 0.0
)
```

A `tool_use` block is one tool call, so the figure is the mean number of calls per tool-calling response.

| Reading | Meaning |
| --- | --- |
| 0.0 | No response called a tool. The `else 0.0` branch prevents a division by zero. |
| 1.0 | Every tool-calling response held a single call. |
| Greater than 1.0 | The expected reading when parallel calls work. |

When a run with independent operations reads 1.0, look at two causes in order.

First, examine the stored history. Badly formatted tool results are the most common cause: all `tool_result` blocks for one assistant turn belong in one user message, and a message per result "teaches" Claude to stop calling tools in parallel.

Second, consider the prompt. Claude 4 and later models make parallel calls by default when a request benefits from several tools, but default prompting might not be enough. The stronger system prompt is wrapped in `<use_parallel_tool_calls>` tags. It begins "For maximum efficiency, whenever you perform multiple independent operations, invoke all relevant tools simultaneously rather than sequentially. Prioritize calling tools in parallel whenever possible."